Message threads, which let Claude API calls after a conversation's first upload only their new messages, can end up slower than sending no thread at all. A continue is one of those later calls. When a continue can't go on, the whole conversation is uploaded again. An SDK helper may carry out that resend, or drop the thread, and application code receives no error in either case. The way to catch it is to read request bytes and count the large requests that come after the first call of each conversation.